Plugin marketplace syncing from Rosa's self-hosted GitLab server broke around the time that a fellow admin was editing its settings. She wonders whether he swapped the token, and she hopes to find the old one in the activity history.

The Claude Compliance API answers only the first question. Its `gitlab_configuration_updated` activity, in the feed at `GET /v1/compliance/activities`, records an organization admin's update to a self-managed GitLab configuration, and it never records secret credentials, only whether they were replaced. The optional boolean `access_token_updated` says whether the access token was replaced in that update. The activity also has an optional boolean `custom_ca_certificate_updated`. Rosa may see `hostname` too, but that doesn't mean that the server address changed: the GitLab instance's hostname is immutable and is included only for context.